The moments when a user is still working out a question can be used to make Claude's answer start sooner. If the application warms the cache during that time, before the query is sent, time-to-first-token goes down. The Claude Cookbook at platform.claude.com/cookbook calls this approach speculative prompt caching and demonstrates it in a recipe dated May 2025.